How many editions of this skill exist? An operations engineer asks this while auditing what her group has stored on the Claude platform, and she has only the skill's identifier to start from. The beta Skills API answers it with List Skill Versions, a `GET` request on the versions path of that skill:

```
GET /v1/skills/{skill_id}/versions
```

She replaces `{skill_id}` with the skill's identifier and needs no version value, since the path names the whole collection of versions belonging to one skill. Create Skill Version uses this identical path with `POST`, so her audit script must use `GET`. To look at one version on its own, the API has a separate operation, Get Skill Version, at `GET /v1/skills/{skill_id}/versions/{version}`.